Serving an MCP server's tools from a Claude Managed Agents (beta) self-hosted sandbox in Python starts with two environment variables, `ANTHROPIC_ENVIRONMENT_KEY` and `ANTHROPIC_ENVIRONMENT_ID`, and a `/workspace` directory created ahead of time. The key becomes the client's `auth_token`. In this excerpt from an async function, `mcp_session` is an initialized MCP `ClientSession`. Each listed tool passes through `async_mcp_tool`, imported from `anthropic.lib.tools.mcp`, and the results join the built-in toolset in `EnvironmentWorker`.

```python
environment_key = os.environ["ANTHROPIC_ENVIRONMENT_KEY"]
environment_id = os.environ["ANTHROPIC_ENVIRONMENT_ID"]

async with AsyncAnthropic(auth_token=environment_key) as client:
    listed = await mcp_session.list_tools()
    mcp_tools = [async_mcp_tool(tool, mcp_session) for tool in listed.tools]
    await EnvironmentWorker(
        client,
        environment_id=environment_id,
        environment_key=environment_key,
        workdir="/workspace",
        tools=lambda env: [*beta_agent_toolset_20260401(env), *mcp_tools],
    ).run()
```